Sales Analytics Agent, a Claude marketplace plugin for Salesforce pipeline review preparation, can get its data in four ways. A user can connect with the Salesforce server included in the plugin, or connect with the CLI (command-line interface). The other two options are trying a sample and using a redacted CSV file.